When overriding user callbacks in the Zoom Video SDK for Windows, the helper type depends on which callback is being written. The Zoom plugin's `video-rendering.md` example (`anthropics/knowledge-work-plugins`) shows two cases that share a user list parameter:

```cpp
IVideoSDKVector<IZoomVideoSDKUser*>* userList
```

Ahead of that list comes a parameter named `helper`. A user helper, `IZoomVideoSDKUserHelper*`, goes to the callback for joining users, `onUserJoin`. A video helper, `IZoomVideoSDKVideoHelper*`, goes to the callback for video status changes, `onUserVideoStatusChanged`.